Token counts returned at the moment a Claude API dream is canceled should not be recorded as the final totals for that job, because they can still move once the response has been sent. The field affected is `usage` in the reply from `POST /v1/dreams/{dream_id}/cancel`. That route is Cancel a Dream in the Dreams API, a research preview whose dreams are asynchronous memory-store reorganization jobs.